A security reviewer is comparing ways to deploy an AI agent service and wonders whether the security design changes depending on who runs the servers.

For Claude Managed Agents, Anthropic says the same four principles apply whether Anthropic hosts everything, the customer hosts just the sandbox, or the customer hosts the whole service:

1. The brain and the hands are split. The harness (brain) calls Claude, and the sandbox (hands) is where the agent's code runs.
2. Credentials stay out of the sandbox.
3. Network access can be limited.
4. Every session leaves a full record.

The reviewer can use this one list for all three arrangements, though some mechanics differ. A customer who hosts the sandbox, for example, sets the network limits in its own firewall. Hosting the whole service entered private beta on November 12, 2026.